**What clock is the hourly runtime charge based on? And does fanning out to parallel threads multiply it?**

For a Claude Managed Agents session (beta), the runtime cost is priced on `usage.active_seconds`, the running time reported on the session object. Java and PHP call it `usage.activeSeconds`, and C# and Go call it `Usage.ActiveSeconds`. The list rate for running time is $0.08 USD per hour.

Parallel threads don't multiply the figure. The session-level `active_seconds` counts overlapping activity from concurrent threads once, so a minute in which four threads are all active adds one minute of running time, not four. Each thread's model tokens are still priced into the session's list cost at that thread's own served model.